**Model switches across platforms**

A mid-conversation model switch treats preserved thinking (the `thinking` blocks replayed from earlier turns) identically on every platform. If one Claude model reads another model's blocks, it reads them wherever both models are offered, and that includes Amazon Bedrock and Microsoft Foundry. Claude Fable 5.1 reading thinking from Claude Opus 5 is one such pairing, and it holds on any platform that carries both. Guidance that limits a pairing to a named list of platforms is out of date.